**Code review: a support app that relays customer text to Claude Managed Agents**

The pull request forwards each customer's message, unchanged, as a `user.message` event, and configures the built-in tools like this:

```json
{
  "type": "agent_toolset_20260401",
  "default_config": { "permission_policy": { "type": "auto" } }
}
```

**Comment 1: customers can influence approvals.** Under `auto`, the server evaluates every tool call, and it reads `user.message` text as the developer's intent. Untrusted customer input sent there is read the same way and can get a call allowed. We would not let a customer run shell commands unreviewed, so `bash` needs `always_ask`.

**Comment 2: web pages matter too.** A fetched page is not treated as our intent, and neither is a tool result, an MCP response or an inter-thread message. The server can read all of them, though, and their wording may push a decision toward allowing a call. This agent has no job on the web, so disable both web tools.

Suggested replacement, which keeps `auto` as the default:

```json
{
  "type": "agent_toolset_20260401",
  "default_config": { "permission_policy": { "type": "auto" } },
  "configs": [
    { "name": "bash", "permission_policy": { "type": "always_ask" } },
    { "name": "web_fetch", "enabled": false },
    { "name": "web_search", "enabled": false }
  ]
}
```

**Comment 3: say why when rejecting.** Once `bash` pauses, our reviewer answers with a `user.tool_confirmation` event, using `"result": "allow"` or `"result": "deny"`. Include the optional `deny_message` on denials, because the agent receives it as the rejected tool result and can try another approach:

```json
{ "type": "user.tool_confirmation", "tool_use_id": "sevt_def456", "result": "deny", "deny_message": "Read .env.example instead" }
```